**We use partial clones on our Linux build boxes to save disk. How does Claude Code's `/ultrareview` deal with them?**

It depends on your git version. Claude Code 2.1.285 changed `/ultrareview` uploads on macOS and Linux in two ways for partial clones, meaning clones made with `--filter`. On git 2.31 or newer, a partial clone is sent as a working-tree snapshot; before this release the command would fall back or refuse when git's version looked too old. On older git versions, a partial clone that is missing some of its working tree's files is refused instead of being fetched. The changelog for 2.1.285 also notes that a clone made without `--filter` uploads.